**Q:** I piped `cost.amount` straight into our dashboard as dollars, and every Claude Enterprise project looks a hundred times too expensive. What did I miss?

**A:** The unit. Amounts in Usage and Cost Analytics API cost rows are decimal strings in cents, so `"86400.000000"` is $864.00 USD, not $86,400. This applies to both `amount` and `list_amount` in a row's `cost` object, including in the beta reports by claude.ai project and project tag. Parse the string and divide by 100. In Python:

```python
from decimal import Decimal

dollars = Decimal("86400.000000") / 100
print(f"${dollars:.2f}")  # $864.00
```

A `list_amount` of `"96000.000000"` converts the same way, to $960.00 USD.